**Decision guide: which kind of help fits the situation?**

Claude may show two kinds of crisis support in a banner or in its responses: crisis helplines, which offer a trained person by phone, text, or chat at any time of day, and a digital safety plan provided by the nonprofit Koko. Some situations belong elsewhere.

**A medical emergency, an active injury, or immediate physical danger.** Contact emergency services or go to the nearest emergency room. The number is 911 in the US and Canada and 112 in much of Europe.

**A crisis, or thoughts of hurting yourself right now.** Contact a helpline at claude.findahelpline.com, or emergency services if the danger is immediate. A safety plan is not a substitute for crisis support.

**Overwhelming feelings, or a need to be heard.** Helpline responders listen without judgment, help you work through feelings and next steps, and can build a plan for staying safe with you.

**Worry about a friend or family member.** A helpline can help you think through how to be there for them.

**Longer-term care.** Helplines give immediate support and do not provide ongoing therapy, but they can point you toward community resources, support groups, or mental health services.

**Preparing for hard moments.** A safety plan is a short, personal guide. It helps you spot your warning signs and sets out what helps you cope, whom to reach out to, and how to make your surroundings safer.

**A question about Claude, your account, a technical issue, or billing.** Neither helpline responders nor Koko can address these, because both are separate from Anthropic. Visit support.claude.com, check your account settings for help options, or flag a concern with the thumbs down button on any Claude response.